Before her developers add a reporting tool to Claude, Hana, an IT administrator at a logistics firm, keeps a simple inventory of which outside address each tool talks to. A developer has requested a plugin for DevExpress report work, and she needs to fill in that column.

The plugin is Dx Reporting, from the Claude marketplace. Under "What's included", its listing shows a connector, meaning a link from the plugin to an outside service, named Dxdocs, with the note "Connects to api.devexpress.com". That host name is what Hana records. Dxdocs appears alongside the plugin's six skills for DevExpress XtraReports and its agent, DevExpress Report Designer Expert. She can confirm the entry at claude.com/marketplace/plugins/dx-reporting.